**Enterprise Frontier Safeguards and cloud-platform inference in Claude Science**

Enterprise Frontier Safeguards aren't available for the Claude Science desktop app. Neither is inference through a third-party cloud platform or through your own cloud tenancy. The app runs on computers your organization controls, while Anthropic provides the Claude models it calls. The standalone app closed on December 16, 2026 (January 8, 2027 for Enterprise), and Claude Science is now in Claude.